**Q: What reasons for taking a participant off the study drug or device does the clinical-trial-protocol skill in anthropics/healthcare cover?**

Anthropic's skill lists ten criteria for protocol Section 7.1, Discontinuation of Study Intervention:

1. Disease progression, per protocol-defined criteria.
2. Unacceptable toxicity that meets permanent discontinuation criteria.
3. Intercurrent illness, meaning an illness or condition preventing safe continuation.
4. Investigator decision, based on a safety concern.
5. Participant decision, withdrawing consent for the intervention while agreeing to continued follow-up.
6. A major protocol deviation requiring discontinuation.
7. Pregnancy detected during the study.
8. Persistent non-compliance with the study intervention.
9. Death.
10. Sponsor decision, when the study is terminated or the intervention is deemed unsafe.